Claude Mythos Preview supports keep-tail compaction, the Messages API beta that summarizes older turns and preserves recent ones word for word, on the Claude API alone. It is absent from the model lists for Amazon Bedrock, Amazon Bedrock (bedrock-runtime), Claude Platform on AWS, Claude Models on Google Cloud (Google managed), and Microsoft Foundry under either Anthropic or Azure hosting. Its model ID for the feature is `claude-mythos-preview`.